"The backup is done, so why is Claude still waiting?" asks a developer of a home server manager. The last progress update already listed the final folder copied, so the code closed the call with an empty result.

For async tool calls, the Claude API does accept a `completed` result that has no `content`. The drawback is that Claude might then call `wait`, the tool it uses to wait on running calls, expecting more output. When a running result (one with `"status": "running"`) has already carried the last of the output, the call should end with a final result that holds a brief statement:

```json
{
  "type": "tool_result",
  "tool_use_id": "toolu_01",
  "content": "Job 12 has finished.",
  "status": "completed"
}
```

The folder list doesn't need to be repeated, since Claude already has it from the earlier update. One short sentence that names the job is enough.